Five minutes without data is the point at which a started stream fails by default in the Anthropic PHP SDK. An application that streams Claude API replies may want a longer or shorter allowance, either for everything a client sends or for a single request. The example gives a client ten minutes, written as seconds:

```php
use Anthropic\RequestOptions;

$client = new Client(
    requestOptions: RequestOptions::with(streamIdleTimeout: 600),
);
```

The request option that moves this limit is named `streamIdleTimeout`.